A game studio prototyped character dialogue in Python, where Claude's lines appeared progressively. Now the feature is being ported to a C# tool and a Go server, and the engineers can't find a method with the name that they used before.

The method that starts a Messages API stream has a different name in several Anthropic SDKs. In all of them, the call keeps the HTTP connection alive with server-sent events, which deliver the response incrementally. The general name, used in Python, is `.stream()`. These languages differ:

| SDK | Streaming call |
|---|---|
| Java | `.createStreaming()` |
| C# | `.CreateStreaming()` |
| Go | `.NewStreaming()` |
| PHP | `->createStream()` |
| Rust | `.create_stream()` |

The studio's C# tool therefore calls `.CreateStreaming()`, and its Go server calls `.NewStreaming()`.